For per-tool counts in a monitoring system, a Claude Code hook can emit a counter each time it runs. The metric string embeds the tool name, read from the `.tool_name` field of the hook input, and `nc` delivers it to the host `statsd.local` on port 8125:

```bash
echo "hook.pretooluse.${tool_name}:1|c" | nc -u -w1 statsd.local 8125

exit 0
```

Once the counter is sent, the hook exits 0. Anthropic's plugin-dev plugin shows this under the heading Metrics Collection in the advanced reference of its hook-development skill.